**`pause_turn` belongs in every server-tool agent loop**

`pause_turn` is the Claude Messages API stop reason that appears when the server-side loop running server tools, such as web search, reaches its iteration limit, which is 10 per request by default. Every agent loop that uses server tools should have a case for it. The continuation can itself come back paused, so the case needs to cope with repeated pauses rather than a single one.